Auto-drafted investigation reports, synthesized customer data and recommended actions are the support that financial crime analysts receive from Claude at a European digital bank. The analysts are assisted in their work by the model. This deployment belongs to N26 and is described in Anthropic's customer story about how the bank has used Claude since 2024.